# How to Run a First Managed Agent with the Anthropic Python SDK

A managed agent is an agent loop that Anthropic runs for you. This Python script, which uses the `client.beta` namespace, has one running `claude-opus-5` create a file and count its lines.

**1. Create the agent, environment and session.** The agent is made once and can serve many sessions. The environment defines the sandbox. Every session receives a sandbox of its own, and the file is written there. The session is a single run, and its `title` is optional.

```python
import anthropic

client = anthropic.Anthropic()

agent = client.beta.agents.create(
    name="Line Counter",
    model="claude-opus-5",
    system="You are a helpful agent that completes small file tasks.",
    tools=[
        {"type": "agent_toolset_20260401", "default_config": {"enabled": True}}
    ],
)

environment = client.beta.environments.create(
    name="line-counter-env",
    config={"type": "cloud", "networking": {"type": "limited"}},
)

session = client.beta.sessions.create(
    agent=agent.id,
    environment_id=environment.id,
    title="Count lines demo",
)
```

**2. Open the stream, then send the kickoff.** A stream carries only events that happen after it opens, so the first message goes inside the `with` block. The parameter is `events`, plural, and takes a list.

**3. Read events in the same block.** Branch on `event.type`: `agent.message` carries Claude's text, `agent.tool_use` names the chosen tool, and `session.status_idle` signals that the agent stopped and awaits input.

```python
with client.beta.sessions.events.stream(session_id=session.id) as stream:
    client.beta.sessions.events.send(
        session_id=session.id,
        events=[{
            "type": "user.message",
            "content": [{
                "type": "text",
                "text": "Create a file in the temp directory, "
                        "count its lines, and report back.",
            }],
        }],
    )
    for event in stream:
        if event.type == "agent.message":
            for block in event.content:
                if block.type == "text":
                    print(block.text, end="", flush=True)
        elif event.type == "agent.tool_use":
            print(f"\n[tool] {event.name}")
        elif event.type == "session.status_idle":
            print("\n--- Agent done ---")
            break
```

This demo quits at the first idle event. A real app should inspect `event.stop_reason.type` before it treats the work as complete.